**Rating a parsed onboarding record against a firm's rules grid**

Once an onboarding record has been parsed, a firm's know-your-customer and anti-money-laundering (KYC/AML) rules grid can be applied to it. In the Claude marketplace's Operations plugin, that evaluation produces three things: a risk rating, a list of all rule outcomes that cites the rule behind each one, and flags on anything missing or worth escalating. The step is intended to follow the plugin's `kyc-doc-parse` skill, and the skill that performs it is `kyc-rules`.